**Which subagent produced this user message? (TypeScript Agent SDK)**

Some `type: "user"` messages in a TypeScript Agent SDK stream come from subagents, such as a message holding the `tool_result` of a tool call the subagent made itself. To attribute one to the right subagent, read the `agent_id` field on the `SDKUserMessage`. Main-thread messages don't have it, and for a nested subagent the value names the nested one, not the subagent that spawned it. Agent SDK v0.3.292 is the minimum release with this field.

```typescript
function label(message: SDKUserMessage): string {
  return message.agent_id ?? "main thread";
}
```